**At least 70% passing and zero harmful answers**

Drafted playbooks must score ≥70% ✅+⚠️ with no 🚫 (harmful) grades before setup can proceed to installation, and missing either condition sends setup back to the playbook-drafting phase, Mine. The scores come from a blind test: 5–10 past incidents, set aside during Mine and kept out of drafting, are replayed and marked ✅/⚠️/❌/🚫 in a fresh context. The resulting grading table is the output of Phase 3, Validate, in the On-Call Kit, Anthropic's kit for on-call work with Claude (anthropics/oncall-kit).